The `WorkloadIdentityCredentials` class is imported from the `anthropic` Python package and passed as `credentials` to federate an Azure managed identity. It takes four IDs plus `identity_token_provider`, the function that fetches the Microsoft Entra token, handed over without being called. This version targets an Azure VM; `<APP_ID>` is the audience app registration's client ID.

```python
import os

import anthropic
import requests
from anthropic import WorkloadIdentityCredentials

def fetch_entra_token() -> str:
    response = requests.get(
        "http://169.254.169.254/metadata/identity/oauth2/token",
        headers={"Metadata": "true"},
        params={"api-version": "2018-02-01", "resource": "api://<APP_ID>"},
        timeout=5,
    )
    response.raise_for_status()
    return response.json()["access_token"]

client = anthropic.Anthropic(
    credentials=WorkloadIdentityCredentials(
        identity_token_provider=fetch_entra_token,
        federation_rule_id=os.environ["ANTHROPIC_FEDERATION_RULE_ID"],
        organization_id=os.environ["ANTHROPIC_ORGANIZATION_ID"],
        service_account_id=os.environ["ANTHROPIC_SERVICE_ACCOUNT_ID"],
        workspace_id=os.environ.get("ANTHROPIC_WORKSPACE_ID"),
    ),
)

message = client.messages.create(
    model="claude-opus-5-6",
    max_tokens=1024,
    messages=[{"role": "user", "content": "Hello from Azure"}],
)
```